Localizing a video game means walking through hundreds of dialogue files, and a studio's agent does it over a long chain of tool calls. Back when it ran on an older model, the developer added a rule so that producers could tell it was still working:

```text
After every 3 tool calls, summarize progress
```

The agent now runs on Claude Sonnet 5, and the rule is still in the prompt.

It is worth trying the agent without it. Throughout long agentic traces (extended runs of tool calls and intermediate steps), Claude Sonnet 5 already provides the user with regular, higher-quality updates. Scaffolding that forces interim status messages may no longer be needed. The developer deletes the line, runs a full localization job and reads what the model reports unprompted. If those updates are the wrong length or cover the wrong things, the prompt can describe them explicitly and give examples.